**`reply_mode` of `null` on a Claude Tag channel**

`reply_mode` is `null` in the JSON of a Slack channel that stores no reply mode, the setting for how Claude participates. In the Claude Tag API (beta, Claude Enterprise organizations only), a read of what applies, made with `include_inherited` set to `true`, names its source as:

```json
{"type": "default"}
```

Claude uses `automatic` in that channel, with two exceptions: a person chose a mode in Slack, or a person attached the channel to an on-call setup before Claude's first use.